A recruiting coordinator building a plugin in Claude Cowork notices that Claude's multiple-choice questions have no "Other" choice, and her team's process doesn't match any listed answer. She wants to know how to give her real answer.

She can type it. The create-cowork-plugin skill in Anthropic's knowledge-work-plugins repository directs Claude to put its questions through AskUserQuestion, and that tool always shows a Skip button and a free-text input box for custom answers. For that reason the skill tells Claude to leave `None` and `Other` out of the options. The skill also tells Claude not to assume that "industry standard" defaults are correct.